**Compatibility brief: refusal responses on Claude, for an architecture review**

*What is being assessed.* A refusal response is what Claude returns when a safety classifier declines a request: a 200 with `stop_reason: "refusal"` and a `stop_details` object.

*Platforms.* Support is stable on Microsoft Foundry, Claude Models on Google Cloud (in its Google managed and Anthropic managed forms), Claude Platform on AWS, Amazon Bedrock, Amazon Bedrock (bedrock-runtime), and the Claude API.

*Models, by family.*

| Family | Supported models |
| --- | --- |
| Fable | `claude-fable-5-2`, `claude-fable-5-1`, `claude-fable-5` |
| Mythos | `claude-mythos-5-2`, `claude-mythos-5-1`, `claude-mythos-5` |
| Opus | `claude-opus-5-6`, `claude-opus-5-5`, `claude-opus-5` |
| Sonnet | `claude-sonnet-5-6`, `claude-sonnet-5-5` |
| Haiku | `claude-haiku-5-5` |

*Fields that depend on the request.* Some parts of `stop_details` are conditional, and the design shouldn't assume them. `recommended_model` is included only when the request set `fallbacks`, and it is no guarantee, since the named model might not accept that request as valid. `fallback_credit_token` and `fallback_has_prefill_claim` come with one of the fallback credit betas.

*Known incompatibility.* The `fallbacks` setting can't be combined with batch requests. A shared request builder that adds it everywhere will break the batch path. When a `server-side-fallback` beta is present, batch creation is rejected with a 400 error naming the request. When it is absent, that one request returns as an errored result. The builder should add `fallbacks` on non-batch requests only.